**Which tools in the AfterShip Channels for TikTok Shop plugin for Claude deal with stores, products and orders?**

Nine of the tools on its Claude marketplace listing fall in that group. Stores and categories are covered by `get-ecommerce-categories`, `get-ecommerce-stores` and `get-sales-channel-stores`. For products and their listings there are `get-products` and `get-product-listings`. Orders come under `get-orders`, and shop performance under `get-tiktok-shop-performance`. The remaining two share the "smart list" wording in their names: `smart-list-products` and `get-smart-list-result`. Of these nine AfterShip Channels tools, `smart-list-products` is the only one whose name does not begin with `get-`.